A freelance-turned-in-house brand strategist juggles many small requests a day and wants a quiet place to hand them to an assistant, see progress, and know when it cannot open something.

Hema Thanki of Anthropic's product marketing team has an arrangement like that with Claude Tag, as described in Anthropic's August 28, 2026 article. Claude Tag brings Claude into Slack. She keeps a private channel with Claude and puts requests in separate threads, @-mentioning it as she would a colleague. There Claude reads whatever she pastes or attaches, searches the Slack workspace and public documentation, and works in the background, posting a progress checklist that it updates as it goes. Its access is deliberately scoped: it works only from channels and documents it has been granted, and it tells her when it lacks access.